**Open Targets in the Claude Marketplace**

Open Targets is one of the plugins listed in the Claude marketplace, and its page is at claude.com/marketplace/plugins/open-targets. The listing opens with a one-line description: "Drug target discovery and prioritisation platform." A drug target is something in the body that a medicine is designed to act on. The description names two activities around such targets. Discovery is the work of finding candidates, and prioritisation is the work of deciding which candidates should come first.

The listing then describes the Open Targets Platform itself. It calls the platform "a comprehensive tool" and says that it supports the systematic identification and prioritisation of potential therapeutic drug targets. The word "potential" matters in that sentence, because it marks the targets as candidates for therapy. The word "systematic" applies to both tasks, identifying targets and ranking them.

The same description explains the method in three steps:

1. The platform integrates datasets that are publicly available.
2. From that integrated data it builds target-disease associations, meaning links between a target and a disease.
3. It scores those associations.

The inputs, by the listing's account, are therefore public datasets, and the results are scored pairings of targets and diseases. The characterisation of the platform as comprehensive is the listing's own wording.